**Q: I'm hill-climbing my Claude app for lower cost and want to add a prompt instruction that should save tokens. Do I just run a round and see?**

Do the arithmetic first, because the instruction has a cost of its own. Multiply its input tokens per request by the number of requests per case, and set that against the saving you predict:

```
per-request input tokens × requests per case
```

For instance, a 200-token instruction in an app that makes 10 requests per case adds 2,000 input tokens to each case. If those tokens cost more than the predicted saving, the candidate is disqualified on paper. Some prompt-text ideas fail this check, and dropping them early means no eval round is spent on them.